**Which fields do I set to join a Zoom meeting without logging in, using the Windows Meeting SDK?**

Set the `userType` of your `JoinParam` to `SDK_UT_WITHOUT_LOGIN`, then fill the `JoinParam4WithoutLogin` struct found at `joinParam.param.withoutloginuserJoin`. The Zoom plugin's Windows Meeting SDK guide supplies the meeting number in `meetingNumber`, the user name in `userName`, and the passcode in `psw`.

```cpp
JoinParam joinParam;
joinParam.userType = SDK_UT_WITHOUT_LOGIN;

JoinParam4WithoutLogin& param = joinParam.param.withoutloginuserJoin;
param.meetingNumber = meetingNumber;
param.userName = userName;
param.psw = passcode;
```

In the guide's `CreateAndJoinMeeting` function, `meetingNumber` is a `UINT64`, while `userName` and `passcode` are `const wchar_t*`. The filled `joinParam` is then passed to the meeting service's `Join`.